Microsoft Foundry (hosted on Azure) names eight models in total for interleaved thinking, Claude's reasoning between tool calls, on the Messages API. The Available group has seven: Claude Opus 5.5, Claude Opus 5, Claude Opus 4.8, Claude Sonnet 5.6, Claude Sonnet 5.5, Claude Sonnet 5 and Claude Haiku 5.5. The eighth is Claude Haiku 4.5, which is in beta and interleaves only with the deprecated extended thinking and the beta.